**Q: What IAM permissions should the nodes running Claude Managed Agents sandboxes have? I was going to reuse our standard node role, since network policy blocks the metadata server anyway.**

Give the sandbox nodes the least cloud identity you can, rather than a general-purpose role. That means a node IAM role or service account with no permissions beyond pulling images and writing logs. The network policies of the `cma-sandboxes` chart do confine running sandboxes, but the node's credentials should stay out of reach even if a policy slips.

On EKS, set the instance metadata hop limit to 1, with IMDSv2 only, so that a pod cannot reach the node's credentials. On GKE, use metadata concealment or Workload Identity, which the sandbox nodes need anyway.